Handler-based refusal fallback in C# keeps its state per conversation, and a `using` block marks where a given conversation's state applies. This matters for applications that set `BetaRefusalFallbackHandler` in their client's `Handlers`, the route taken outside the Claude API and Claude Models on Google Cloud (Anthropic managed). The block is opened with `fallbackState.Use()`, and the object behind that variable comes from the Anthropic C# SDK's `BetaFallbackState.Create()`.

```csharp
var fallbackState = BetaFallbackState.Create();
using (fallbackState.Use()) { ... }
```